After moving his agent's new sessions onto a consolidated set of memories, an operations engineer still sees the earlier set in his workspace and wants to put it away. In Claude Managed Agents these sets are memory stores, and Dreaming, the batch job that distills transcripts, writes its result to a new store, so the old one is still there afterwards.

Anthropic's "Agents that remember" workshop (Code with Claude 2026) lists retiring the old store as an optional last step, done by archiving it. With the preview `ant` CLI, where `$MEM` holds the old store's ID, the command is:

```bash
ant beta:memory-stores archive --memory-store-id "$MEM"
```

In the Console, he goes to **Memory Stores**, clicks the three dots on the relevant store and chooses Archive.